Five jobs in an RPG Maker project each have their own Claude command: finding bugs (`/bug-hunt`), walking through a single map (`/explain-map`), checking plugin order and conflicts (`/plugin-audit`), following a switch, variable, item or quest (`/trace`) and drawing how maps connect (`/world-map`). These five come bundled with one skill, `rpg-maker-helper`, in a Claude marketplace plugin from oasis-b named RPG Maker Helper.